**We run everything through Git and CI. Does it make sense to treat Claude's Slack repo access the same way, or is the claude.ai UI the intended route?**

Your setup is a good match for the Claude Tag API, which is in beta and limited to Claude Enterprise organizations. A Claude Tag Bundle gives Claude GitHub repository access wherever it's attached in Slack, and managing its repositories through the API fits three cases:

- You keep a version-controlled list of the repositories that Claude can use from Slack.
- A pipeline grants or removes a team's repositories.
- You want Claude to read a repository but not write to it.

The UI still has its place: for a one-time change, edit the Bundle in claude.ai.